Marisol runs a small online shop selling handmade candles, and she already uses Claude for much of her daily planning. She wishes she could handle her paid advertising in the same place instead of treating it as a separate chore. A plugin listed in the Claude marketplace, the Adspirer Advertising Agent, is built for that. It lets a user run ad campaigns from Claude, and the link between Claude and the ad platforms goes through an MCP server that Adspirer itself hosts. Marisol would find the listing at claude.com/marketplace/plugins/adspirer-advertising-agent. With the plugin, she could work on her campaigns on platforms such as Google Ads or Meta Ads from Claude, with Adspirer's hosted MCP server carrying out the connection.